**Page scrolling actions in Claude Code's `Scroll` context**

`scroll:pageUp` (PageUp) and `scroll:pageDown` (PageDown) move the conversation by half the viewport height, not a whole screen, when Claude Code's fullscreen rendering is enabled. `scroll:halfPageUp` and `scroll:halfPageDown` behave identically; they are unbound and exist for vi-style rebinds. Full-height movement comes from `scroll:fullPageUp` and `scroll:fullPageDown`, which also have no default keys. All six are actions of the `Scroll` keybinding context.